**How to locate platform tools when running alts-brief**

The alts-brief skill in Anthropic's Claude for Financial Advisors plugin builds a brief on a household's alternative investments. Its first step reads from all three alts platforms, iCapital, Addepar and CAIS, because a household can hold funds on several of them, and every platform that returns data is used. Each read needs the names of that platform's connector tools. The skill gives Claude this procedure for finding them.

1. Take tool names from Claude's own tool list when they appear there. Do not guess a prefix such as `mcp__icapital__*`, since real connector tool names use opaque, unpredictable prefixes.
2. If a platform's tools are missing from that list, run `ToolSearch` by the system's own name. The names that come back are the ones handed to the platform's read. If none come back, the dispatch says so, and what the read returns shows whether the platform is connected.
3. Use `ListConnectors` only to explain a gap, never to establish one. It can answer "No installed connectors found" in a session that has several live, working connectors, and in some clients it renders a user-facing card rather than returning data. An empty result means unknown, never "nothing is connected".
4. When `ListConnectors` does return entries, read `enabledInChat`, not `connected`.

One combination needs particular handling:

```
connected: true
enabledInChat: false
```

A connector in this state is authenticated but switched off for the current chat. Claude is to tell the advisor that they can enable it in this chat, rather than report it as unconnected. Where `connected` is missing or `null`, the status is unknown, which is different from disconnected.